**HTTP 400 when fetching work queue statistics**

When a request for an environment's work queue statistics comes back with HTTP status 400, the response body's `error.details.error_code` is the place to look. It may contain `organization_on_hold` or `claude_code_key_creator_not_member`. Since both codes share the same status, that field is what tells them apart. General HTTP errors are possible too, as with every method of the Claude API. The endpoint in question is the beta Get Queue Statistics, `GET /v1/environments/{environment_id}/work/stats`.